`allowAgentAnnotation`, `allowCustomerAnnotation`, `piiMask` and `remoteAssist` are Zoom Cobrowse SDK initialization settings that the zoom-cobrowse-sdk skill ties to particular features. The first two go with annotation tools. The skill links `piiMask` to hiding sensitive data from agents and `remoteAssist` to remote assist, which lets agents control the customer's page. The skill is part of the partner-built Zoom plugin in the anthropics/knowledge-work-plugins repository.